**I've got a big cached conversation going with thinking on, and I'm nervous about touching anything. What can I safely change between Claude API requests?**

Four kinds of change leave the prompt cache intact for tools, the system prompt and messages alike:

- changing the thinking `display` setting
- explicitly setting a value to its default
- appending per-message effort, as opposed to changing the top-level effort
- adding guidance to the latest user message

Sending the same settings again also keeps the cache, of course. The changes to be careful with are `thinking.type` and `budget_tokens`, which miss the message cache, and top-level effort, which can miss it.